While adding account creation to a fitness tracker's connector, a developer reads the server logs. An incoming request from Claude carries a `client_id` that doesn't match the OAuth app in the Claude Console, and the developer suspects a misconfiguration.

The mismatch is expected in signing in with Claude (beta). When a person clicks **Continue with Claude** while adding the connector, Claude sends the browser to the connector's authorization endpoint with `idp_hint=claude`:

```text
https://auth.example.com/authorize?response_type=code&client_id=CLAUDE_CLIENT_ID&...&idp_hint=claude
```

`CLAUDE_CLIENT_ID` stands for the client ID that the developer's server uses for Claude. In this request, Claude is the OAuth client asking for access to the person's account with the fitness product. The value is therefore not the client ID of the developer's OAuth app, and comparing the two is the wrong check.